The Batch API takes 50% off both input and output for Claude Haiku 4.5. The model's base prices are $1 / MTok for input and $5 / MTok for output, where MTok means one million tokens. Applying the discount brings batch requests to $0.50 per million input tokens and $2.50 per million output tokens.